An architecture firm on Claude Enterprise has an internal portal, and its lone developer keeps pasting in screenshots from claude.ai to show how many staff are active and what they spend. He wants the portal to fetch those figures itself.

The Claude Enterprise Analytics API has endpoints for engagement, adoption, and cost data: user activity, active-user summaries, project, skill, and connector usage, plus cost and usage reports. The endpoint reference is at https://platform.claude.com/docs/en/api/beta/organization/analytics.

The primary owner creates an Analytics API key, which carries the `read:analytics` scope, at https://claude.ai/admin-settings/api-access; a Console Admin API key cannot call this API. Every request sends the `anthropic-version` header, and the default rate limit is 60 requests per minute for the whole organization. Currency amounts arrive as decimal strings in cents, so `"41280.000000"` means $412.80 USD. The API returns no activity for Claude Code used through Amazon Bedrock.